Three functions in a real estate agent's Claude application all look up property values. One is expensive per call, one fails often, and one is what staff nearly always use. The developer, Amara, finds that her lookup treats them as equals because their descriptions read alike.

Her application uses client-side tool search, where Claude calls a `tool_search` tool and her code ranks tools by how closely their meaning matches the query. The Claude Cookbook recipe "Tool search with embeddings" (November 24, 2025) suggests adding tool metadata to that search ranking, and names usage statistics, cost information and reliability scores as candidates.

Since the search runs in her own code, Amara can record those values for each tool and factor them in when ordering matches. The recipe offers this as a next step beyond its implementation, which uses the Anthropic Python SDK and the beta header `advanced-tool-use-2025-11-20`.